When trial data are produced in one place and handed to another group, the protocol should say what each party is responsible for. The same kind of assignment applies across the award site, the clinical sites, the laboratories, the Data Coordinating Center (DCC) and, where there is one, the IND/IDE sponsor. It spans collecting data, reviewing data, trial materials and reports, and retaining source documents, files and records, along with the coding dictionaries and any reconciliation processes. These instructions belong to "Data Collection and Management Responsibilities" in the NIH/FDA protocol template held in Anthropic's anthropics/healthcare repository.